**Freezing tool text**

Freezing tool text means holding each tool's name, description and `input_schema` fixed from the start of a conversation to its end. It is the remedy for two prefix breaks that invalidate earlier `thinking` blocks on Claude API models such as Claude Fable 5.1: `tool_schema_changed`, from an edited definition, and `tool_set_changed`, from an added or removed plain tool. When the available tools must vary, the harness adds or withdraws them by reference and does not edit the tool list.